Retry handling is part of what gets inspected in an eval runner before `/claude-api hillclimb` begins its rounds of changing a Claude-powered app and re-scoring it. A request retry passes inspection when it does two things. It backs off with jitter, meaning the wait between attempts includes random variation, and it is recorded in a count. A runner that absorbs retries, resending requests and leaving no visible tally, fails this check and needs attention before round 1.